**Checking which tags a claude.ai project has**

To confirm that a tag change took hold, or to look at a Claude Enterprise project's labels before altering them, read them through the beta Admin API. In Python, pass the project ID to the retrieve method:

```python
client = anthropic.Anthropic()

project_tags = client.beta.organization.apps.projects.tags.retrieve(
    "claude_proj_01KGp4eZNug9ri4kE35RSppq"
)
print(project_tags.tags)
```

The result is a `project_tags` object with `claude_project_id` and a `tags` map, matching what setting tags returns. When the project has no tags at all, that map is the empty object `{}`.